**Protecting an agent's system prompt in the cache**

An agent loop on the Claude API has two caching needs. Its costly static system prefix should stay readable from cache regardless of later changes in `messages`, and its lengthening conversation should be cached as it grows. A marker on the final static system block meets the first need, and a request-level field meets the second on models and platforms that accept it. The result pairs an explicit breakpoint with automatic caching.

```json
{
  "system": [
    {"type": "text", "text": "<large shared prompt>", "cache_control": {"type": "ephemeral"}}
  ],
  "cache_control": {"type": "ephemeral"}
}
```